**Step 5 of the `custom-connector` skill: the tier decision record**

The `custom-connector` skill in Anthropic's Claude for Manufacturing plugin connects plant systems by working down a seven-tier access ladder that runs from vendor MCP to scheduled export. At Step 5 it tells Claude to pick a tier and write down which one it chose, why, what was ruled out, and the evidence behind each exclusion. In the skill's words, "The decision record matters more than the code." It gives two reasons: the next engineer reads that record, and it stops the same question being re-litigated in three months.